Commands and jobs that produce large amounts of output can swell the context of a Claude Code session. To keep it lean, Anthropic suggests making noisy commands quieter and delegating output-heavy work to subagents, which do the job and return just the answer rather than all the output. This advice appears in the Anthropic webinar "Maximizing Value from Claude Code", which is available on demand.